# Masking by sensitivity, by character and by step: a comparison

The Zoom plugin in Anthropic's knowledge-work-plugins GitHub repository is partner-built, and its Form Completion Assistant use case describes how to hide form data from a support agent who is viewing the form through the Zoom Cobrowse SDK. It lists three privacy protection patterns (full masking, which it recommends, partial masking and contextual masking) and separately describes progressive masking by tier. The approaches differ in what decides visibility.

**By sensitivity (progressive masking).** Tier 1 fields, namely SSNs, passwords and credit cards, are never visible to the agent and are selected with `".pii-mask, [data-privacy='full']"`. Tier 2 fields, bank account numbers and tax IDs, start masked and may be unmasked with consent; their selector is `"[data-privacy='optional']"`. The example's settings hand only the Tier 1 selectors to `maskCssSelectors`, the setting that lists which fields to mask.

**By character (partial masking).** Part of a value stays readable, such as the last 4 digits. The use case states that this lacks native support and needs custom code, such as `'*'.repeat(value.length - 4) + value.slice(-4)`. Its suggested uses are account numbers and phone numbers, where the area code is shown.

**By step (contextual masking).** The selectors change as the customer advances through the sample loan form:

```javascript
const maskingRules = {
  1: ".none",              // No masking on basic info
  2: ".ssn, .dob",         // Mask ID fields
  3: ".account, .routing", // Mask financial fields
  4: ".none"               // No masking on loan details
};
```

A comment in the use case notes that updating SDK settings dynamically "Requires re-initialization in current SDK version".